While reviewing a pull request, Tomasz notices that a colleague's nightly job edits customer names in the Claude API without ever mentioning each customer's kind of access. He worries that the omission will reset that setting every night.

It will not. On the Claude API's Update User Profile endpoint, `POST /v1/user_profiles/{user_profile_id}`, the `access_type` body parameter is optional. A user profile is the record of an entity that a platform serves through the API, and it stores an access type. When `access_type` is present in the request, it replaces the stored access type. When it is omitted, the stored access type is left unchanged. The parameter's type is `UserProfileAccessType` or null, and the endpoint's example response shows the value `"application"`.

The nightly job can go on sending only `name`. A request should include `access_type` when the stored access type is meant to be replaced.